An IT administrator gets tickets from developers whose Claude Code refuses to start, while others report commands being blocked. Nothing in the company-wide configuration has been edited for months, but it may contain a typo that used to be harmless.

The Claude Code 2.1.345 notes (December 10, 2026) listed a breaking change that had been in effect since 2.1.283. Managed `sandbox` settings that hold an invalid value are no longer ignored, and they can restrict commands or stop startup. An old mistake in managed settings can therefore produce both symptoms. The administrator can look for it by running:

```bash
claude doctor
```

This command lists most such values, not all of them. If the output is clean and the trouble continues, she should read through the managed `sandbox` settings herself and correct any invalid value.